An IT manager looks after software for a company whose staff use Claude on the Team plan, some for coding and some only for conversation. An engineer asks when the company will get the new arrangement in which Claude takes a described goal and manages the work, and the manager needs an accurate answer.

That arrangement is the new version of projects. Anthropic said on September 17, 2026 that it was rolling out in stages, starting with Claude Code, with chat, Cowork, Team, and Enterprise to follow. The first stage was a beta for select Pro and Max Claude Code users. The manager can therefore tell the engineer that, as of that announcement, Team was named among the later stages, alongside Enterprise, and that chat and Cowork were also due after Claude Code.